**Who said what: claims about Claude via AWS AI Factories, sorted by speaker**

Anthropic's announcement of Claude via AWS AI Factories, which runs Claude in a customer's data center on a deployment operated by AWS, contains statements from three organizations.

**Anthropic on who could benefit.** Its examples are types of organization, not named customers: national agencies that need sovereign infrastructure for cyber defense, chip makers with sensitive IP to protect, and trading firms running a proprietary strategy. Anthropic says these "could all benefit from running Claude on critical workloads."

**Anthropic on Amazon.** The announcement disclosed that Amazon is an investor in Anthropic.

**Akbank.** The bank spoke of potential: "we see significant potential for Claude running on AWS in our data centers to create value across our business by helping our teams resolve customer requests faster and better manage risk." Strict local regulations in Türkiye govern where its systems and data must reside, Akbank said, and it views AWS AI Factories as an important opportunity to build the sovereign infrastructure it needs there.

**Forlex.** This builder of AI for the legal sector described its market: "Law firms in Brazil face strict professional confidentiality obligations and data protection rules, so many need sensitive client data to stay within their own data centers." Forlex called AI Factories a natural next step in its partnership with AWS, one that lets it apply frontier AI like Claude to high-stakes legal work without compromising data sovereignty.